Every hour or so, Kofi copies notes from his long coding sessions into a text file. He works on a mobile game and assumes that once the conversation grows too large he will have to start fresh and paste a hand-written summary back in.

Claude Code manages this limit itself through compaction. Claude has a context window, which sets how much conversation, file content, command output and other material it can store and reference. Once a session reaches that limit, Claude Code compacts the conversation: it automatically determines what it can remove or summarize so that the context window shrinks to a usable size again. Kofi doesn't need to pick what to trim. Because compaction drops or condenses material, he can add back a detail he cares about at any point while Claude works.